A two-person team runs a recipe-suggestion app, and their build installs whatever new release of their Claude library appears, as long as the first number in the version stays the same. They assume such updates can never break anything.

That assumption is too strong for the Anthropic Python SDK, the `anthropic` package used to call the Claude API. The SDK generally follows Semantic Versioning (SemVer) conventions, but certain backward-incompatible changes may ship in minor versions. Three kinds qualify: changes that affect only static types without breaking runtime behavior, changes to internals that are technically public but not intended or documented for external use, and changes not expected to impact the vast majority of users in practice.

The team should therefore run the app's tests after a minor upgrade of `anthropic` and before deploying it.